A reviewer for a podcast transcript search tool asks its developer exactly what Anthropic could do with the company's AWS key. For Claude's customer-managed encryption keys (CMEK) with AWS KMS, the key policy answers this in three Allow statements. The developer's own account keeps full control. Anthropic's role can encrypt and decrypt under an organization condition, and it can describe the key with no condition.

```json
{
  "Version": "2012-10-17",
  "Statement": [
    {
      "Sid": "AccountRootAdmin",
      "Effect": "Allow",
      "Principal": {
        "AWS": "arn:aws:iam::<AWS_ACCOUNT_ID>:root"
      },
      "Action": "kms:*",
      "Resource": "*"
    },
    {
      "Sid": "AllowAnthropicCMEKCrypto",
      "Effect": "Allow",
      "Principal": {
        "AWS": "arn:aws:iam::915198916910:role/anthropic-cmek-client-us"
      },
      "Action": ["kms:Encrypt", "kms:Decrypt"],
      "Resource": "*",
      "Condition": {
        "StringEquals": {
          "kms:EncryptionContext:anthropic:org_uuid": ["<ORGANIZATION_UUID>"]
        }
      }
    },
    {
      "Sid": "AllowAnthropicCMEKDescribe",
      "Effect": "Allow",
      "Principal": {
        "AWS": "arn:aws:iam::915198916910:role/anthropic-cmek-client-us"
      },
      "Action": "kms:DescribeKey",
      "Resource": "*"
    }
  ]
}
```

The developer replaces `<AWS_ACCOUNT_ID>` with the AWS account ID and `<ORGANIZATION_UUID>` with the Anthropic organization ID.